# Decision guide for administrators: Claude Code 2.1.304

The Claude Code 2.1.304 release of October 19, 2026 raised four decisions for people who manage Claude Code and its Code Review feature for an organization.

**Which review level should the organization use?**
Code Review gained three levels: Quick, Standard and Deep. Owners make the choice for the organization, and Standard is the default. If one repository needs something different, an Owner can give it a level of its own and leave the organization's level as it is.

**Should repositories be selected individually or all at once?**
If every repository in a GitHub organization should be reviewed, use the option added to the Code Review admin settings. It removes the need to select repositories one by one, and it also covers repositories that are added later.

**Should an organization's setting act as a ceiling?**
A managed mod can enforce one. Mods hook into Claude Code events, and this release changed their `settings.read` hooks to receive every settings layer and to rewrite the merged result. Capping is possible for `cleanupPeriodDays` too, the value that the retention sweep reads.

**Does your policy allow hooks from plugins only?**
If so, review the skills that people use. From 2.1.304, a skill used in the main conversation lost its `allowed-tools` when the policy kept its hooks out. A skill that ships hooks and also depends on `allowed-tools` is the kind to check.